**What one streamed call does with server-side tools**

A single `client.beta.messages.stream()` call in the Anthropic Python SDK can cover several rounds of work when server-side tools are enabled: Claude writes search code, the code execution tool runs it, and the cycle repeats before the call returns. The Claude Cookbook's agentic search demo, configured with `claude-sonnet-5-5`, showed this on a question about bank CEO tenure. That question finished within one turn after 4 code-execution tool calls and 56 seconds, with 130 input tokens, 3,842 output tokens and 39,703 cache-read tokens.